**In the claude-tag-oncall plugin, what is a "volume graph" actually for?**

The plugin's charts reference, `references/charts.md`, defines the volume graph as a plot of one metric over time, and the metric is the one that the incident moved. It is one of three fixed chart shapes for oncall work with Claude Tag in Slack, alongside the time chart and the ingress/egress graph. The volume graph is the shape for questions like "how big is the incident", "did the fix help" and "is traffic back to normal". Its heading puts the purpose briefly: did the volume move, and when.